An IT administrator at an engineering firm gets the same request from several employees: they want Claude to work with the company's own knowledge. Most of them use Pro or Max accounts, and they assume that any paid subscription includes this.

The feature they are asking about is Enterprise Search, one of the Claude features for working with tools, company knowledge, and the web, alongside Connectors and Research. Enterprise Search is available only on the Team and Enterprise plans. Free, Pro, Max, and Ultra do not include it, so paying for Pro or Max is not enough. Research is different in this respect, since it comes with Pro, Max, Ultra, Team, and Enterprise. To give staff Enterprise Search, the administrator needs the firm on a Team or Enterprise plan.